Reading a single notice from Anthropic, as opposed to the whole list, takes one GET request in the beta Compliance API on the Claude platform. The caller fills in the `notice_id` placeholder with the ID of the notice wanted. Among the API's Review endpoints, this one is called Get Review Notice.

```
GET /v1/compliance/review/notices/{notice_id}
```